CoDesign, a design plugin for AI agents in the Claude marketplace, has two kinds of export named in its listing. The first is print PDFs, for which the listing mentions CMYK, the color model used in printing, and bleed, the margin of artwork that extends past the trim edge. The second is videos.